A junior advisor has been handed a lengthy portfolio report an hour before the team's weekly discussion. Her manager will ask what stands out, and she would like to arrive with something to say about it.

Reviewing a report is one of four uses that Orion describes for the Orion plugin for Claude, which links Claude with Orion Connect, Orion's portfolio accounting solution, and Redtail, its CRM. The method is short: the user points Claude at a report. Orion says two things come back. The notable activity in the report is called out, and talking points are ready for use. Those talking points are intended for the next client conversation or the next team conversation, so the junior advisor can use the same approach for the internal discussion and for a later client call.